The `report-pack` skill in Anthropic's Small Business plugin chains two other skills from the same plugin. `report-builder` produces the report pack itself, and `business-pulse` wraps that pack in a snapshot of the business so the numbers come with context. The skill states its premise plainly: owners already have the report they want in their head, and what they lack is that report showing up on Monday without them chasing it.